**Q: How do I see subagent text as it's generated? Managed Agents, Python.**

Use per-thread delta streaming. In the Claude Managed Agents API, which is in beta under the header `managed-agents-2026-04-01`, each session thread has a stream that accepts the same `event_deltas` parameter as the session-level stream. Open the stream of the subagent's thread with `event_deltas` set, and that subagent's text previews in real time. The session-level stream can't do this job alone: it previews the primary thread's text, and it shows a subagent's output only after the whole turn is buffered. The Anthropic Python SDK supports `event_deltas` on thread streams from `anthropic>=0.118.0`.